To call Claude Opus 5.6 through the `InvokeModel` or `Converse` API on Amazon Bedrock, an application works with the `bedrock-runtime` endpoint and needs the model ID meant for it. Whereas the Claude API names this model `claude-opus-5-6`, Bedrock's listed ID adds `global.anthropic.` at the front:

```text
global.anthropic.claude-opus-5-6
```